The React Native Video SDK and the Flutter Video SDK are both described as mobile wrappers by the Zoom plugin's `build-zoom-video-sdk-app` skill in anthropics/knowledge-work-plugins. The skill labels them with different architectures: helper/event for React Native and event-driven for Flutter. Each guide includes an example of a tokenized session join flow, at `react-native/examples/session-join-pattern.md` and `flutter/examples/session-join-pattern.md` respectively.